A missing `OK` after issuing a certificate from your new self-supplied certificate authority (CA) means a Claude Enterprise MCP tunnel replacement must pause with nothing revoked. Fix whatever setup error occurred and issue the certificate again, leaving the recorded old Secret name intact. The certificate under test is `tls.crt`, stored in the `mcp-tunnel` Secret on Helm or at `data/tls.crt` in the Docker Compose deployment directory. Beside the new `ca.crt`, pipe it to `openssl verify`:

```bash
# Docker Compose
sudo cat /path/to/mcp-tunnel/data/tls.crt | openssl verify -no-CApath -no-CAstore -CAfile ca.crt

# Helm
kubectl -n mcp-tunnel get secret mcp-tunnel -o jsonpath='{.data.tls\.crt}' | base64 -d |
  openssl verify -no-CApath -no-CAstore -CAfile ca.crt
```